**Checking MCP server connections in the Python Claude Agent SDK**

An application built on the Python Claude Agent SDK sometimes needs to know the connection status of its MCP servers. Release 0.1.23 provided a public way to ask for that status, so the code does not have to reach into private internals of the SDK. The query is a method on the `ClaudeSDKClient` class, and its name is `get_mcp_status()`.